A consulting firm's developer is filling in a config file for a tool that manages Claude in Slack, and it asks for Slack's workspace ID. He has a `wrkspc_` value from another project and a "team ID" exported from Slack, and doesn't know which belongs there.

The team ID is correct. The tool calls the Claude Tag API, which manages Claude Tag in Slack (beta, Claude Enterprise organizations only). Slack's API calls a workspace a team, so Slack's workspace ID is the team ID. It starts with `T`, or with `E` for an Enterprise Grid. The `wrkspc_` value identifies a Claude Platform workspace and is unrelated.

Slack's own channel IDs start with `C` or `G`. These Slack values go in the `slack_workspace_id` and `slack_channel_id` query parameters, and in bodies and responses they appear as `slack.workspace_id` and `slack.channel_id`.